**How can I get a first draft from Claude Cowork that sounds like me and is faster to check?**

The account briefs are useful, but I end up reformatting them, and I never know which parts to verify first.

**Answer:** There is one habit for each problem. For format and tone, take an example you like, such as an earlier brief, and drop it into the working folder, the folder on your machine that you point Claude at. Claude matches its structure and voice.

For review, add this line to your prompt:

```
flag anything you're not confident about
```

The flagged items tell you where to look first when you go through the draft.